A translation glossary service treats `idp_hint=claude` in an incoming URL as evidence that Claude sent the request, so its draft code approves such connections automatically.

That parameter is not evidence. Anyone can add it to a URL, and it proves nothing about the person or about the OAuth client behind the request. In the beta flow for signing up with Claude from a connector, the authorization server always shows its permission screen, the page where a person allows a client to access their account. The screen lists the client's name, the host of the client's `redirect_uri`, and the email address of the person's account with the service. The first two show which client is asking, in case it isn't Claude. The email address lets the person notice a wrong account. Signing in with Claude is a Beta Service and can change.